A sheet-music arranging assistant on `claude-opus-5-5` runs on a client library that can't pass custom headers, so the beta `"drop_block"` setting is out of reach. A long session fails with the Claude API 400 "The block is bound to a different conversation", raised when a thinking block fails the prefix check.

Manual cleanup gets it moving:

1. Delete the block the error names, along with every `thinking` and `redacted_thinking` block that follows it. Removing only the named one makes the error name the next invalid block.
2. If the history holds `role: "system"` messages or two messages of the same role in a row, delete every `thinking` and `redacted_thinking` block instead, because the named position can be lower than the array index.
3. Keep all other blocks and send the request again.
4. Leave the deleted blocks out permanently.